The primary stream, the session's event stream in Claude Managed Agents (beta), carries lifecycle events for the threads of a workflow run (an executing program that runs many agents): `session.thread_created`, `session.thread_status_running`, `session.thread_status_idle` and `session.thread_status_terminated`. Message events from those threads aren't included, so read them on each thread's own stream. As for webhooks, the server sends thread webhooks for a run's thread exactly as for any child thread.